For work with a company's financial statements, Claude can be given tools called `get_income_statement`, `get_balance_sheet` and `get_cash_flow_statement`. Segmented financials have their own tool, `get_segmented_financials`, while metrics have two, `get_financial_metrics` and `get_financial_metrics_snapshot`. All six belong to Financial Datasets, the Claude marketplace plugin whose listing counts "financial statements and metrics" among the data it offers for company and market research.